**`overloaded_error` on a request that bills nobody but us**

*I thought the billing-related 503 only hit customer-paid traffic. We use linked billing, yet a request on our own account got one too. And how long should I wait?*

Both kinds of request can get it. For a request that bills a customer under Claude Platform linked billing (beta), 503 `overloaded_error` means the Claude API couldn't confirm whether it can bill that customer, so it didn't serve the request and didn't bill it. A request that bills no customer gets the same error when the Claude API can't read your organization's billing settings.

The response is the same either way: retry with backoff. When a `retry-after` header is present, wait at least that long before the next attempt.